Denise schedules referrals at a family practice in Ohio. Each referral form carries a ten-digit provider number, and she has been checking those numbers one by one against an old spreadsheet that nobody updates. She wants to ask Claude who a number belongs to and get an answer from the federal registry.

The NPI Registry connector fits this job. It gives Claude access to the National Plan and Provider Enumeration System (NPPES), run by the Centers for Medicare & Medicaid Services (CMS). Through it, Claude can validate, look up and search healthcare providers in the United States by their National Provider Identifier (NPI). The integration relies on Claude's ability to use remote connectors, so Denise first connects it under Settings > Connectors by finding "NPI Registry" and clicking "Connect". She can then ask, "Check if NPI 1234567893 is valid and what type of provider it belongs to."